**The Claude Code policy location that does not enforce**

A registry location that a Windows user can write to without elevated privileges is suitable for convenient defaults but not for enforcing policy. Among the four places Claude Code looks for managed settings, one fits that description, and it also ranks lowest in priority: the Windows user registry key `HKCU\SOFTWARE\Policies\ClaudeCode`. Its counterpart `HKLM\SOFTWARE\Policies\ClaudeCode` needs admin privileges to write and resists tampering.